**An old script of mine calls `client.get` directly on the Anthropic client and asks for the HTTP response class through `cast_to`. I last touched it on a 0.x release. What's different in the 1.x Python SDK?**

The response type moved packages. In `anthropic` Python SDK 1.x the HTTP layer is `httpx2`, a maintained, API-compatible fork of `httpx`. On the low-level methods (`client.get`, `client.post` and the others like them), what was `cast_to=httpx.Response` in 0.x corresponds to `httpx2.Response`:

```python
import httpx2

response = client.get(..., cast_to=httpx2.Response)
```

The returned object has attributes identical to the old class, so the lines that read from `response` stay as written. Update any annotation or `isinstance` check in the script that still names `httpx.Response` for this value.